Rubric review, in eval hill-climbing on a Claude-powered app, is triggered by a count of three. A failure bucket is a cluster of failing cases, and when one of them has resisted three rounds of content that looks correct, its rubric is re-read ahead of any work on round four. The review may end with an edit. In that case everything is re-graded, and the size of the shift in grades is quantified.